A tooling developer builds a Claude Code plugin with three skills. All three need the same template file, which he has been copying into each skill's folder. They also generate a cache that he wants to keep when the plugin updates.

Two variables address these problems, and Claude Code substitutes both only in plugin skills.

`${CLAUDE_PLUGIN_ROOT}` is the plugin's installation directory. It reaches scripts or files bundled anywhere in the plugin, including resources shared between its skills. `${CLAUDE_PLUGIN_DATA}` is the plugin's persistent data directory, which survives plugin updates. It suits installed dependencies, generated files, and caches that must outlive an update.

```markdown
Read the template at ${CLAUDE_PLUGIN_ROOT}/templates/report.md.
Save the cache to ${CLAUDE_PLUGIN_DATA}/cache.json.
```

With these lines he keeps a single template and a lasting cache. A skill outside a plugin gets neither substitution.